Agentic tooling, deterministic automation, or both: choosing among these three is where Claude is told to begin when designing a Zoom MCP workflow, one where an MCP-capable client uses Zoom through tool calls. No task is routed anywhere until the problem has been sorted this way. That classification is the first of five steps in `design-mcp-workflow`, a skill in the Zoom plugin, which is partner-built and published in the anthropics/knowledge-work-plugins GitHub repository.